# Questions and answers: keys for mod-drawn areas in Claude Code

**How do I change what the fullscreen diff panel compares against?**
Press Ctrl+X B while the panel is open. The action is `app:cycleDiffBase`, and the order is this session, then uncommitted, then branch. It is handled by `cc-plugin-diff`, the built-in mod that draws the panel `/diff` opens in fullscreen rendering.

**The panel lists more files than fit. How do I see the rest?**
The same mod handles `app:diffFileListUp` (Ctrl+Up or Meta+Up) and `app:diffFileListDown` (Ctrl+Down or Meta+Down), which scroll the file list when it overflows.

**Can I shrink the strip of mod controls above my prompt?**
Yes. That strip is the band above the prompt, and Ctrl+X Ctrl+A runs `abovePrompt:toggle`, which reduces it to a one-row hint or restores it.

**How do I reach the band and the panes by keyboard?**
Use Ctrl+X Tab, bound to `abovePrompt:focus`. Focus goes into the band first, visits each open pane next, and returns to the prompt after the last pane. This action and `abovePrompt:toggle` apply in the `Chat` keybinding context.

**Which actions scroll the band?**
The band reuses the pane scroll actions. Its `AbovePrompt` context maps Up, Down, PageUp, PageDown, Home and End to `pane:scrollUp`, `pane:scrollDown`, `pane:pageUp`, `pane:pageDown`, `pane:top` and `pane:bottom`.

**How do I give the band different scroll keys?**
Bind the pane scroll action inside an `AbovePrompt` block of `~/.claude/keybindings.json`. This example assigns `k` and `j` for the band:

```json
{
  "bindings": [
    {
      "context": "AbovePrompt",
      "bindings": {
        "k": "pane:scrollUp",
        "j": "pane:scrollDown"
      }
    }
  ]
}
```

Claude Code detects the edit and applies it without restarting.